**Timeline: A Candidate's Path Through the Interview Guide**

This sequence traces a hiring process using the example stages and rules in the interview guide reference of job-post-builder, a skill in Anthropic's small-business plugin.

**Before the interviews.** The guide is written in the five recommended sections: Role Summary, Interview Stage Map, Competency Question Bank, Scoring Rubric, and Debrief Guide.

**The interview stages.** The reference's example map lists four.

1. A recruiter runs the phone screen and assesses communication and baseline fit.
2. The hiring manager interview examines role-specific scope and leadership.
3. In the peer interview, a team member looks at collaboration and working style.
4. A senior IC (individual contributor) leads the skills/case interview, covering technical depth and problem-solving.

**Scoring.** Interviewers rate competencies on a 1–5 scale. A 5, Exceptional, exceeds the bar and would be a top 10% hire for that competency. Strong, at 4, clearly meets the bar with specific and compelling evidence. A 3, labeled Meets bar, reflects adequate evidence with some gaps but nothing disqualifying. Below bar, a 2, means the gaps are significant and the person would need close management in that area. A 1, Does not meet bar, is a clear deficiency that would be a blocker for the role.

**Opening the debrief.** Each interviewer shares scores first, before discussion begins, so that there is no anchoring.

**Discussion.** The group concentrates on competencies where scores diverged and identifies any disqualifying signals apart from the overall score.

**Decision.** The reference frames the final question as "Would we be excited to have this person on the team?", not just "Did they clear the bar?"